Scores and grades for a repository's CLAUDE.md files, the files holding its project memory, can be obtained as a detailed quality report. That report is followed by proposals for targeted additions, chosen according to whatever gaps were found. Both outputs come from the CLAUDE.md Management plugin in the Claude marketplace, specifically from its claude-md-improver skill.